Claude is answering again in the lunch-chat channel of an architecture firm, although the developer destroyed that channel's Terraform resource to silence it. The firm's workspace has Claude turned on for every channel that sets no value of its own.

A channel removed from Claude Tag (Claude in Slack) inherits whether Claude is on, so Claude can come back. The removal also deleted the channel's settings, sessions and memory, which can't be undone.

With Anthropic's Terraform provider, which calls the Claude Tag API (beta, Claude Enterprise organizations only), the way to get only Claude off is to keep the channel resource and set `enabled = false`:

```hcl
resource "anthropic_beta_claude_tag_slack_channel" "lunch" {
  slack = {
    workspace_id = "T01ABCD2EFG"
    channel_id   = "C0123456789"
  }

  settings = {
    enabled = false
  }
}
```

On an existing resource, leave the other settings in place, because Terraform clears a setting that is left out, except the channel's reply mode.